**Does a held message expire while you're detached?**

If another session messages your Claude Code background session and the message is held for approval, the dialog doesn't time out while there's no terminal attached, even when the usual deadline has passed. The risk of losing the message starts after you attach: an approval dialog left unanswered for one whole deadline period is closed and its message discarded. That period is set by `dialogExpiry` and is five minutes unless changed.